Operations staff at a car-wash chain put a gateway in front of outbound traffic, and it expects each call to say which team sent it and from which environment. The developer can't see where those labels go in a command-line call to the Claude API.

The `ant` CLI reads extra HTTP headers from the `ANTHROPIC_CUSTOM_HEADERS` environment variable. Each header is written as `Name: value`, one per line:

```bash
ANTHROPIC_CUSTOM_HEADERS="X-Team: docs
X-Environment: staging" ant models list
```

Two conditions apply. The variable requires the latest version of `ant`. On Claude Models on Google Cloud (Anthropic managed), the CLI ignores it, so custom headers are not available there. Adding `--debug` prints the request to stderr, which lets the developer see the headers that the command sends. Exporting the variable makes other programs in that terminal that read it send the headers too.